A small business owner's ads go out under their own name and are seen by their neighbors, so wording that sounds generic can, in Anthropic's view, be worse than no ad at all in a local market. That reasoning explains why Claude is told to read the shared voice profile before drafting any copy. The instruction comes from `reference/ad_copy.md`, the file on owner-voiced ads and Canva handoffs that belongs to the ad-manager skill of the Small Business plugin in the anthropics/knowledge-work-plugins repository on GitHub.